**Filing mail away and summarizing it on a timer**

To get a summary at a set time, a listener in Anthropic's email-agent demo wakes at that time, queries emails, analyzes what it finds, and sends the summary; this sequence is called the Scheduled pattern. To file messages away automatically, a listener runs a basic filter, archives what matches, and marks it read, with a notification as an optional last step; that sequence is Auto-Archive. Both come from the listener-creator skill in the claude-agent-sdk-demos repository.